No matter which platform serves Claude, a per-request reasoning budget is set through the same API. For the Claude API, both Amazon Bedrock variants, Claude Platform on AWS, Google Cloud and Microsoft Foundry, support for extended thinking (the deprecated `budget_tokens` feature) appears only under the Messages API. With the Python SDK on the Claude API, a request to Claude Haiku 4.5 looks like this:

```python
client = anthropic.Anthropic()

response = client.messages.create(
    model="claude-haiku-4-5",
    max_tokens=16000,
    thinking={"type": "enabled", "budget_tokens": 10000},
    messages=[{"role": "user", "content": "What is 25% off $120?"}],
)
```

Claude 4.7 and later models answer this `thinking` setting with a 400 error.